**Why did we get a 404? Two cases on an EFS platform**

Platforms serving customers with Enterprise Frontier Safeguards (EFS) have troubleshooting that addresses error codes, along with refused changes and missing controls. A 404 error can appear at two points in the status webhook flow, with a different meaning at each. That flow uses organization webhooks, which exist only on Claude Platform.

**Case 1: the 404 comes while registering an endpoint.**

The team is subscribing to `user_profile.program_status_updated` by listing it in `enabled_events` (`enabledEvents` in the Java and PHP SDKs, `EnabledEvents` in C# and Go). A 403 or 404 at registration calls for the webhook registration fixes. An organization approved to offer EFS usually has no need to request access to organization webhooks.

**Case 2: the 404 comes while handling an event.**

The handler retrieves the user profile named in `data.user_profile_id` and gets a 404. Here the error means that the user profile was deleted. Deletion is an action open to a platform that is ending EFS for a customer, so check whether a colleague offboarded this one.

**How the other offboarding actions look**

Three actions make up offboarding: shifting traffic away, taking off the eligibility mark, or deleting the profile. Removing the mark shows up differently from deletion. The profile's `programs.efs` field reads `null` (`None` in Python and Rust, `nil` in Ruby, `Optional.empty()` in Java), and that result is expected. The same `null` with the mark untouched is a problem to follow up, because the customer has no status. Moving traffic off EFS is the response when `programs.efs.status` is `rejected`, except for customers on zero data retention (ZDR) instead of EFS, who follow the rules for stopping ZDR.